An ephemeral variable, declared with `ephemeral = true`, is the exception to the rule that a saved Terraform plan records every variable's value. Use it for each variable that supplies a write-only argument of the Anthropic Terraform provider (`anthropics/anthropic`). You can recognize those arguments by the `_wo` ending on their names, as in `headers_wo` on `anthropic_beta_telemetry_destination`. Add this line to the variable's declaration:

```hcl
ephemeral = true
```

Saved plans should still be treated as secrets.